**Q: I see two worker subcommands in the `ant` CLI, `poll` and `run`. They sound like synonyms to me. What separates them?**

One takes work from the queue, and the other handles a session that has already been claimed. Both serve a `self_hosted` environment in Claude Managed Agents (beta).

`ant beta:worker poll` claims work items from the environment's queue and runs each session in process. If you add `--on-work`, it calls your script for every work item instead.

`ant beta:worker run` handles exactly one claimed session and then exits. That behavior makes it the command to use as the entrypoint of a per-session sandbox.

```bash
ant beta:worker poll                       # sessions run in process
ant beta:worker poll --on-work ./spawn.sh  # your script handles each item
ant beta:worker run                        # one claimed session, then exit
```